**Q: I've written plenty of try/catch blocks, but I'd like to see what the code-standards skill in plugin-dev's `code-quality` example holds up as the model. What does it do with a caught error?**

It logs the error with context and then throws a more specific error that keeps the original. This JavaScript pattern is in the `code-standards` skill of the sample `code-quality` plugin (plugin-dev plugin, anthropics/claude-plugins-official):

```javascript
async function processData(data) {
  try {
    const result = await transform(data)
    return result
  } catch (error) {
    logger.error('Data processing failed', {
      data: sanitize(data),
      error: error.message,
      stack: error.stack
    })
    throw new DataProcessingError('Failed to process data', { cause: error })
  }
}
```

The awaited call sits inside `try`. In `catch`, `logger.error` receives `sanitize(data)` rather than the raw input, along with `error.message` and `error.stack`. The new `DataProcessingError` carries the caught error through `{ cause: error }`.